Each morning before the help desk opens, Farida's script sends Claude the long product handbook along with a throwaway question, only so the handbook is already cached when the first real ticket arrives. The answer to that dummy question gets discarded unread.

The Claude Messages API supports this warm-up directly. Setting `max_tokens` to `0` in a `POST /v1/messages` request populates the prompt cache without generating a response. The value 0 is the parameter's minimum. Farida marks the handbook block with `cache_control`, which creates a cache control breakpoint at that block, and asks for no output. The relevant body fields look like this:

```json
{
  "max_tokens": 0,
  "messages": [{"role": "user", "content": [
    {"type": "text", "text": "(handbook text)", "cache_control": {"type": "ephemeral"}}
  ]}]
}
```

The breakpoint's time-to-live defaults to 5 minutes, and `"ttl": "1h"` makes it 1 hour, so she should time the script accordingly.